**Is there an official course that goes past the MCP basics?**

*I've built a toy MCP server and want something more advanced. Does Anthropic have structured training for that, and how big is it?*

Yes. Claude Academy offers a course called "Model Context Protocol: Advanced Topics". MCP is short for Model Context Protocol, the open standard that the course is about. It has 11 lessons, arranged in three sections:

1. "Core MCP features", which covers sampling, log and progress notifications, and roots.
2. "Transports and communication", which covers JSON message types and the STDIO and StreamableHTTP transports.
3. "Assessment and next steps", which holds the quiz, "Assessment on MCP concepts".

You can find it under Courses in Claude Academy at academy.claude.com. The course also offers a completion badge.